Fifty links per result and 64 KiB of serialized JSON are the two caps the Claude Code CLI puts on the list of MCP `resource_link` entries it passes to the Python Agent SDK. In two cases the CLI leaves the entry out altogether: a result without links, and a result from a subagent. Code should therefore tolerate a missing key. These rules govern `resourceLinks` in `UserMessage.tool_use_result`, available with Python SDK 0.2.150 and Claude Code v2.1.257 or later.

```python
links = (message.tool_use_result or {}).get("resourceLinks", [])  # empty when omitted
```